Interactive fiction with dozens of branching endings takes Claude a long time to write. For one indie author's story tool, the biggest jobs now and then last so long that the Claude API itself ends them, and the tool's error handler receives a `timeout_error`.

Resumable Messages, a beta feature, is meant for requests that can reach the server's time limit. Once it is enabled, a request that hits the limit ends in a 200 response with `stop_reason: "server_timeout"` in place of the `timeout_error`. Some exceptions apply, so the tool should keep its error handler.

The success path also needs a change. With Resumable Messages on, a 200 status can mean that the request ran into the server's limit. The tool should therefore look at `stop_reason` on each response and treat `"server_timeout"` as its own case.